A Python health check at a coworking-space operator cares about one thing, whether single sign-on is on for the company's Claude organization. The developer guessed a URL ending in `/security_posture/sso_enabled` and also wrote a loop that hunts for a next page.

Neither is needed. The Security posture endpoint of the Claude Compliance API has no subresources, so no URL exists for a single control or for a summary, and its response is not paginated. One `GET` to `/v1/compliance/organizations/{organization_id}/security_posture` returns a `controls` array that is never empty, and the check selects its entry from that array. Here `posture` is the parsed JSON response:

```python
sso = next(
    (c for c in posture["controls"] if c["id"] == "sso_enabled"),
    None,
)
if sso is not None:
    print(sso["status"], sso["current_value"])
```

Any totals are counted from the same array.